Priya, a backend developer, has reached her team's build server from a terminal for years. Her laptop holds a tuned `~/.ssh/config`, a key loaded in her SSH agent, and a jump host that every login passes through. She wants Claude to work on the code on that server, and she dreads entering all of those details again in another app.

An SSH session in Claude Desktop fits: it runs Claude Code on the remote machine while she works in Desktop on her laptop. Desktop makes the connection by running the `ssh` program on her computer, so her config, keys, agent, and jump host are used as they stand. In the **Code** tab she opens the environment selector, selects **Add SSH connection**, and enters the host. The exception is Windows, where in some cases Desktop uses its built-in SSH client instead of `ssh`.